A nonprofit director has a vague idea for a volunteer program and cannot yet say what she thinks about it. She would like to talk it out but does not know how a spoken exchange with Claude flows. Voice mode in the Claude apps, which has run on Claude Opus, Claude Sonnet and Claude Haiku since July 23, 2026, takes turns: Claude listens, pauses to think, and then responds. The short gap after she finishes speaking is therefore part of the design. Anthropic says that with the more capable models, Claude Opus and Claude Sonnet, a person can talk through a half-formed idea and work out what they actually think, and that Claude asks follow-up questions and builds on the user's thinking "rather than handing you an answer."